**I just connected Customer.io to Claude and I'm staring at an empty chat box. What should I ask it first?**

The Customer.io connector's listing in the Claude marketplace suggests four prompts to try:

- "Analyze last month's welcome automation performance."
- "Build a segment of users inactive for 90 days."
- "Draft a re-engagement email and QA it."
- "Why did deliveries drop this week?"

Each one matches something the connector lets Claude do: analyzing campaign performance, creating a segment from a plain-English audience definition, drafting and checking an email, and diagnosing deliverability. The listing says that before any write or delete, Claude names the account and workspace it will change and waits for your yes.